# Exploring a CSV with an Inline Correlation Matrix in the Claude App

A correlation matrix is a grid with one cell for every pair of variables in a dataset, each cell showing how strongly that pair is related. In the Claude app, a person who uploads a CSV file can ask Claude to build such a grid directly inside the conversation. The matrix is clickable and covers every pair, and Claude can flag the patterns that merit a second look. This approach suits someone who has data in hand and wants to see what it contains before settling on an interpretation.

Setup is minimal. The workflow runs on web or desktop at claude.ai, and the uploaded CSV is the only context Claude requires.

The matrix works as an overview with detail on demand. A click on any cell brings up a scatter plot for those two variables. The plot expands underneath while the grid stays where it was, so the overview and the close-up are visible together. With survey data on study habits and GPA, for example, clicking the cell for attendance and GPA shows the scatter for that pair.

Neither a flag nor a strong cell is a conclusion. A striking cell has three possible explanations: the relationship is real, it comes from a confound (another variable that lies behind the apparent link), or it is a quirk of this particular sample. All three look identical on the chart. Claude's flags show where to begin digging, follow-up prompts are the means of telling the three cases apart, and the judgment about what holds up belongs to the person doing the analysis.